# Pre-launch walkthrough: model, deployment and workspace for MCP screenshots

A team is about to ship a feature in which Claude views screenshots produced by an MCP tool. The feature uses the MCP connector, which reaches remote Model Context Protocol servers from the Messages API and is in beta on the Claude API, Claude Platform on AWS, Claude Models on Google Cloud (Anthropic managed) and Microsoft Foundry. Five gates come before launch.

**Gate 1: header.** Send `mcp-client-2026-11-21` and no other MCP beta header, and confirm that the platform accepts it. Without it, images are never delivered.

**Gate 2: model.** Claude Mythos Preview and Claude 4.7 or earlier models, such as `claude-opus-4-7` and `claude-sonnet-4-6`, always have the images left out. The team selects `claude-opus-5-6`.

**Gate 3: deployment.** On a Microsoft Foundry deployment hosted on Azure, images are left out in every case, whatever the header.

**Gate 4: account settings.** Find out whether the organization or workspace uses zero data retention, customer-managed encryption keys or Access Transparency. Any of the three can cause images to be omitted. This gate differs from the earlier ones, as it describes a possibility and not a certainty.

**Gate 5: server.** Connect only a trusted one. Each screenshot gets to Claude before the team's code can look at it, and it may include text meant to steer Claude.

One always-omitted case has no gate because it happens at run time: when the tool reports an error, its image is dropped. For that and any other omission, the `mcp_tool_result` block holds a `text` block where the image would be, so the launch code tests `type` on every item.